**`agents.archive` in the Python SDK is irreversible**

In the Python SDK, `client.beta.agents.archive` takes an agent ID and makes that agent read-only. An agent is the reusable, versioned configuration that sessions reference in Claude Managed Agents (beta, header `managed-agents-2026-04-01`). The change is permanent, since archiving cannot be undone. Sessions that were already running when the call was made continue to run, but new sessions cannot reference the agent, and the API rejects updates to it.

```python
archived = client.beta.agents.archive(agent.id)
```